**Any concrete example of Claude doing marketing work for YMCA South Australia?**

Anthropic's case study gives one: the launch of a new fitness studio at one of YMCA South Australia's recreation centres. Within days, Claude produced email sequences, social media content, website copy and a marketing plan with competitor analysis. The case study says this work would normally have taken the marketing team weeks, and that it arrived at a quality needing minimal revision. The team was then free to focus on the launch itself instead of content production.